# Questions to settle before creating an `anthropic_beta_bedrock_agent`

**What does the resource manage?**
It manages a Claude Managed Agents `agent` on Amazon Bedrock. It belongs to the Anthropic Terraform provider, which is in public beta and whose only official source address is `anthropics/anthropic`.

**Which arguments cannot be left out?**
There are three: `execution_identity` (an IAM role that the agent's sessions can take), `model`, and `name`, which is the agent's human-readable name.

**Who is able to create the agent?**
Creation is open only to a caller that signs in as an IAM role. The reason lies in `execution_identity`: every agent needs a role there, and only that kind of caller can send one.

**How is the model written?**
Amazon Bedrock expects an inference profile ID:

```terraform
model = { id = "us.anthropic.claude-sonnet-5-5" }
```

**What does the `us.` at the front do?**
The prefix determines where the model runs. `eu.` and `global.` are other examples of such prefixes.

**Will the plain name `claude-sonnet-5-5` work?**
No. A Claude model name is refused by Amazon Bedrock with a 400 error.

**What about `anthropic.claude-sonnet-5-5`?**
That ID has no geography prefix, and it draws the same 400 error.

**Can the ARN of an inference profile stand in for its ID?**
It cannot. An inference profile ARN is the third form of model identifier that Amazon Bedrock turns away with a 400 error.